The K–2 guidance in Anthropic's `k12-lesson-plan-creation` skill (repository anthropics/k12-teacher-skills) shapes social studies lessons for the youngest students. Background knowledge is delivered as a read-aloud or class discussion, not as independent reading. Suitable sources are photographs, illustrations, artifacts and oral histories, and dense text is to be avoided. Students discuss the analysis questions orally before they write anything. Vocabulary is capped at 4 words, each defined with visuals or gestures.